# Comparing third-party data flows in Claude's visual and interactive content

On Claude Team and Enterprise plans, visual and interactive content falls into three groups when sorted by who receives data. An administrator explaining the features to colleagues can start from this comparison.

| | Maps and weather | Image results | Interactive inputs |
|---|---|---|---|
| Third-party service | Google Maps | Bing Image Search | None |
| User's prompt sent? | No | No | No third party involved |
| Sent in its place | Generic search request | Generic search request | Not applicable |
| Other data | IP address; location data if the user consented | Anonymized click data, if the user clicks an image's URL | Not applicable |

**The shared rule.** Neither Google nor Bing gets a user's prompt, the message typed to Claude. In both cases Claude turns the query into a generic search request before contacting the provider.

**Where the two providers differ.** The generic request does not travel alone. For a map or a weather answer, Google additionally receives the user's IP address and, given consent, the user's location data. For pictures, the extra item depends on an action: when a user clicks a URL associated with an image, anonymized click data goes to Bing, and like other data sent to Bing it is subject to Microsoft's privacy policy.

**The exception.** Interactive inputs sit outside both flows, because they don't involve third-party services.

A colleague who asks whether Bing or Google can read what they typed to Claude gets the same answer for both: the prompt is not sent, but a generic request and the other data in the table are.